**Internal ticket thread: a tunnel created by Helm, followed through its first week**

*Subject:* MCP tunnel on Claude Platform (research preview), Helm chart with programmatic access, release and namespace both named `mcp-tunnel`.

**Monday, requester:** I left `tunnel.id` as `""` and installed. Which workspace owns the tunnel now?

**Monday, platform team:** An empty ID tells the chart's setup component to create the tunnel itself, in the workspace your federation rule targets. You didn't set `api.wif.workspaceId`, so it is the organization's default workspace. The new tunnel's ID and domain were written to the `mcp-tunnel` Secret.

**Tuesday, requester:** I need the domain to test end to end.

**Tuesday, platform team:** Decode it from that Secret:

```bash
kubectl -n mcp-tunnel get secret mcp-tunnel \
  -o jsonpath='{.data.tunnel-domain}' | base64 -d
```

If you prefer the browser, go to `platform.claude.com/workspaces/default/resources/mcp-tunnels` in the Claude Console. Select the tunnel's workspace in the sidebar picker and open the tunnel's detail page.

**Thursday, requester:** We plan to rotate the token and upgrade the chart. `tunnel.id` is still empty in our values. Will we end up with two tunnels?

**Thursday, platform team:** No. Each of those operations re-runs the setup component, which reuses the ID held in the Secret and does not create another tunnel.

**Friday, requester:** Helm's release-history Secrets contain our `api.wif.federationRuleId` and `api.wif.organizationId`. Is that a leak?

**Friday, platform team:** It isn't. Everything under `api.wif.*` is an identifier rather than a secret. The object to guard is the `mcp-tunnel` Secret, since the tunnel token and the TLS private keys are stored there. Apply our usual practices for protecting Kubernetes Secrets to that namespace.